**Q: Claude Code on Agent Platform just asked whether I want to update my pinned model. Where did that come from, and what happens if I say yes?**

That's the startup model check. When it starts on Google Cloud's Agent Platform (formerly Vertex AI), Claude Code checks that your project can use the models it plans to run. If you pinned an older version and the project can invoke the newer one, you're prompted to update the pin. Accepting writes the new model ID to your user settings file, and Claude Code restarts.

Some pins are exempt: those in the `env` block of managed settings and, on v2.1.354 or later, those in the `env` block of project, local or `--settings` settings, or whose `VERTEX_REGION_CLAUDE_*` variable names a region other than `global`, your default region or the newer version's region.